**Q: Is guaranteeing a call to one named tool still possible anywhere on the Claude API, and what would block it?**

It works on models that accept forced tool calls, and Claude Haiku 5.5 is one example. This Messages API value makes it call `get_weather`:

```json
{
  "tool_choice": { "type": "tool", "name": "get_weather" }
}
```

Two things get in the way. One is the model: Claude Opus 5.6, for instance, returns a 400 error for forced calls. The other is manual extended thinking, the mode switched on with `thinking: {"type": "enabled"}`. While it is on, no Claude model can be forced to call a tool. In that mode, use `tool_choice` type `auto` and say in the prompt when the tool should be used.